**Why would I hand my teammate a list of criteria I decided *not* to use?** She's reviewing the rubric for our Claude meeting-notes eval, and the rejected ideas feel like clutter.

They make her review easier. A rubric is the set of criteria that a judge uses to grade each output, and a reviewer who sees only the final set can't tell whether a missing criterion was weighed and dropped or never considered. Propose it as two lists: the criteria you're including, and the ones you considered and left out, with a line on why for each. If you dropped "lists action items in order" because you thought order didn't matter, she can read that reason, disagree, and pull the criterion back in without having to wonder whether you thought of it.